**Sign out everywhere** is an action on the Members page of claude.ai organization settings that a Claude Enterprise owner can use when no Admin API key exists yet. It ends the same sessions, trusted devices, and OAuth tokens as the beta endpoint `POST /v1/organizations/users/{user_id}/sign_out`, and it removes the same push-notification registrations. Owners can't apply it to their own account; they sign out their own sessions from their account settings in claude.ai.